Unlevered free cash flow (UFCF) is calculated in step 4 of the Discounted Cash Flow process in the initiating-coverage skill's valuation reference, in Anthropic's financial-services repository. The build starts from EBIT, taxes it to reach NOPAT, adds back depreciation and amortization, and subtracts capital spending and the increase in net working capital:

```
EBIT
× (1 - Tax Rate)
= NOPAT (Net Operating Profit After Tax)
+ Depreciation & Amortization
- Capital Expenditures
- Increase in Net Working Capital
= Unlevered Free Cash Flow (UFCF)
```